**Q: I was reading the build-connector skill in Anthropic's Small Business plugin and saw `zapier.com/llms.txt` mentioned. I take it Claude can query that to look up a particular app?**

No, it isn't a search tool. The skill's discovery file describes `zapier.com/llms.txt` and `zapier.com/.well-known/ai-catalog.json` as Zapier's own machine-readable indexes of its discovery surfaces: the MCP, the SDK and the app directory. The file calls them "a map of where to look, not a search tool themselves." They appear as the last step of the fallback used when the Zapier MCP isn't installed or reachable, for cases where it's still unclear which surface to use. App lookups go through `discover_zapier_actions` or the app directory page.